**First step after a failed structured output run in the Claude Agent SDK**

Before rewriting a JSON Schema after a failed run, find out whether the schema was involved at all. A Claude Agent SDK structured output run in TypeScript or Python can end in the same error for two different reasons. The agent's JSON may have failed validation, or a model fallback may have retracted a finished output mid-stream without any retry replacing it. Since the subtype `error_max_structured_output_retries` covers both, the place that shows which one happened is the `errors` list on the error result message.